For organic social results over the last 30 days on Instagram, Facebook Pages, LinkedIn Pages, Threads, TikTok and YouTube, including each platform's best posts, the Claude plugin Windsor.ai for Local Business offers `/social-report`. A different need is a 30-day view per location of Google Business Profile views on Search and Maps, calls, direction requests, website clicks, top search keywords, new reviews and unanswered reviews. The plugin's command for that location report is `/local-report`.